**When evidence widens in a Clinical Trial Forecast run**

Widening the evidence is a job left to later steps of a forecast run, which draw on the run's files and, only if the person permitted it, on outside sources. The setup stage works with less: its input files plus a specialist's existing knowledge, along with a warning against narrowing early. Web access is withheld from it on purpose. That offline stage is the scoping step defined by `forecast_scope.md` in the Clinical Trial Forecast skill, part of Anthropic's anthropics/life-sciences repository.